**A fourth item to request, or a gap to state**

Without a working Zoho Books connector, Claude asks the owner for the Profit and Loss report, the Account Transactions report and the bank statement. A further figure, the count of uncategorised transactions, comes from the Banking screen in Zoho Books. Claude should either request it as a fourth item or note in the close packet that it was not available. That instruction belongs to the month-end-prep skill of Anthropic's small-business plugin.